**Claude Opus 4.8 holds on to its earlier reasoning. What does that cost me, and what do I get for it?**

The cost is context space and input tokens. On a model that keeps thinking from earlier turns, as Claude Opus 4.8 does by default, the blocks you send back to the Claude API occupy the context window and are billed as input. They don't count toward `max_tokens`, which only the current request's thinking draws on.

The benefit is caching: keeping the blocks allows prompt cache hits across the conversation. Retention also has no negative effect on model performance. If window space gets tight, thinking block clearing changes the default, though cached messages miss from a cleared block on.